The batch processing prompt in Anthropic's content moderation guide is the basis for Anthropic's moderation cost figures for Claude Haiku 5.5, Claude Opus 5 and Claude Opus 4.8. Those figures are estimates, and what a developer actually pays might differ. Output tokens can drop even further if the response leaves out `explanation`, the JSON field that states why a message is unsafe.